**Q: Am I reading this right? In a Ralph Loop command, the finishing phrase goes both in the prompt and in a flag?**

That matches the quick-start example in the README of the Ralph Loop plugin for Claude Code. The prompt tells Claude to "Output <promise>COMPLETE</promise> when done", and the `--completion-promise` option names that phrase as the completion signal:

```bash
/ralph-loop "Build a REST API for todos. Requirements: CRUD operations, input validation, tests. Output <promise>COMPLETE</promise> when done." --completion-promise "COMPLETE" --max-iterations 50
```

Here `--max-iterations 50` caps the loop at 50 iterations. According to the README, Claude will implement the API iteratively, run tests and see failures, fix bugs based on the test output, iterate until all requirements are met, and then output the completion promise.